# Code review: mock routes for Managed Agents calls made by the Anthropic Rust SDK

A pull request adds a route list for a mock server that stands in for the API while testing a service built on the Anthropic Rust SDK's beta Managed Agents methods (`client.beta()`). The submitted list:

```text
PATCH /v1/sessions/{session_id}/resources/{resource_id}
PUT   /v1/vaults/{vault_id}
GET   /v1/sessions/{session_id}/threads/{thread_id}/events/stream
GET   /v1/vaults/{vault_id}/credentials/{credential_id}/mcp_oauth_validate
```

**Lines 1 and 2.** The verbs are wrong. The SDK's `update` methods for session resources, deployments, vaults, vault credentials and memory stores all send POST to the object's own path, not PUT or PATCH.

**Line 1, responses.** One fixture can't stand for every call on this path, since `client.beta().sessions().resources()` returns a different type for each verb. `retrieve(ResourceRetrieveParams)` is a GET returning `BetaManagedAgentsGetSessionResource`, `update(ResourceUpdateParams)` is a POST returning `BetaManagedAgentsUpdateSessionResource`, and `delete(ResourceDeleteParams)` is a DELETE returning `BetaManagedAgentsDeleteSessionResource`. If the tests later cover `list(ResourceListParams)`, its route is `GET /v1/sessions/{session_id}/resources` and its type is `Page<BetaManagedAgentsSessionResource>`.

**Line 3.** Remove the `/events` segment. `client.beta().sessions().threads().events().stream(EventStreamParams)` puts `/stream` right after the thread ID.

**Line 4.** The path is right and the verb isn't. `client.beta().vaults().credentials().mcp_oauth_validate(CredentialMcpOAuthValidateParams)`, which validates an MCP OAuth credential held in a vault, sends a POST and returns `BetaManagedAgentsCredentialValidation`.

The corrected list:

```text
POST /v1/sessions/{session_id}/resources/{resource_id}
POST /v1/vaults/{vault_id}
GET  /v1/sessions/{session_id}/threads/{thread_id}/stream
POST /v1/vaults/{vault_id}/credentials/{credential_id}/mcp_oauth_validate
```